`view` is an optional String argument of the `anthropic_beta_bedrock_memory` data source in the Anthropic Terraform provider. It accepts "basic" or "full" and decides whether a `memory` or `memory_version` in the response includes its `content`. The default depends on the operation: `full` for retrieve operations, and `basic` for list, create and update operations. List operations that use `full` return at most 20 items per page.

```hcl
data "anthropic_beta_bedrock_memory" "example" {
  memory_store_id = "memstore_..."
  memory_id       = "mem_..."
  view            = "full"
}
```